**What values can I pass to control whether Claude calls my tools?**

In the Claude Messages API, that control is the `tool_choice` request parameter. The Java and PHP SDKs spell it `toolChoice`, and the C# and Go SDKs spell it `ToolChoice`. It has four options:

- `auto` leaves the decision about calling a tool to Claude.
- `any` requires a tool call, with Claude selecting which tool.
- `tool` requires a call to the tool you name.
- `none` prevents tool calls.

Using `any` or `tool` is called forced tool use, and some models reject it with a 400 error: Claude Fable 5.2 and 5.1, Claude Mythos 5.2 and 5.1, Claude Opus 5.6 and 5.5, and Claude Sonnet 5.6 and 5.5. The `auto` option works on every model.